The Data privacy page of the Claude Console, at `platform.claude.com/data-controls/privacy`, holds the **HIPAA compliance** card that an eligible organization uses to enable HIPAA readiness for the Claude API. Organization admins with the HIPAA management permission see the card. If the address opens a different page, the card is on that page; where that page has a dropdown menu at the top and no card shows, select **Organization**. Enabling is permanent, and an administrator can't disable it later.